A finance-minded team lead is estimating what automated review will cost per pull request. She has the published $1.03 figure for the default setup and wants to know whether her own bill could be higher.

It could. The figure comes from the authors' benchmark of the pull request review crew in anthropics/claude-quickstarts, a set of Claude agents that finds and fixes bugs in pull requests. Those benchmark runs used the dontAsk permission mode, while the crew itself runs in auto mode, where commands are checked. One run of the default setup in auto mode matched the dontAsk results.

The cost depends on where that check happens. Where Claude Code runs its own classifier, the classifier added about $0.74 a pull request. Where the server does the check, it's free. The authors link `results/auto_run.json` for that run.